**Q: Am I right that I can just type "thesis check" and the thesis-tracker skill is supposed to kick in?**

Yes. "thesis check" is one of the trigger phrases listed in the description of thesis-tracker, a skill in the equity-research plugin of Anthropic's anthropics/financial-services repository. The listed triggers are:

- "update thesis for [company]"
- "is my thesis still intact"
- "thesis check"
- "add data point to [company]"
- "review my positions"

In two of these, `[company]` stands for the name you want to work on. The phrases match the three situations the skill is meant for: updating an investment thesis with new information, reviewing the rationale for a position, and checking whether a thesis is still intact.